`severity` is the field that holds the log level in the Claude apps gateway's JSON operational logs, which are enabled with `CLAUDE_GATEWAY_LOG_FORMAT=json` (Claude Code v2.1.319 or later on the gateway server). The value is the level in capitals, such as `INFO` or `ERROR`, with one spelling change: `warn` is written as `WARNING`. Audit events go to stderr too, but the JSON format setting leaves them unchanged. They carry `ts` and `evt` and have no `severity` field.